For weeks, backend developer Duc Goh has been copying useful material by hand from his personal Claude Pro account into his company's Claude Enterprise workspace, where he already has a seat. Now the company has claimed its email domain, his personal account is due to close, and he wonders where moved data would end up.

Hand-copying is unnecessary for anything that can move. When a person with both a personal account and an existing Enterprise account chooses "Bring what you can," the movable data is added to the organization's workspace. Before confirming, Duc sees a list of what will and won't move. Custom skills, Claude Docs, Cowork tasks in the cloud and connected apps stay behind, so he should save what won't move first. Afterward the personal account closes and is deleted with whatever remained, and this can't be undone.